**`oidc.google_groups`: what it does on the Claude apps gateway**

`google_groups` is an optional block under `oidc` in `gateway.yaml`. It makes the Claude apps gateway look up the signed-in user's groups through the Google Workspace Admin SDK Directory API, which is needed because Google's id_token carries no groups claim. The email addresses of the user's groups become that user's groups claim. As a result, `allowed_groups` (who may sign in) and `managed.policies.match.groups` (which managed policy applies) both match on group emails.

```yaml
oidc:
  allowed_groups: [engineering@example.com]
```